**Q: I assumed the TRES wallet upload skill would pop up an HTML form for typing in my exchange API key. Is that how it works?**

It doesn't. Step EX-3 of the `tres-wallets-upload` skill in the TRES Finance plugin for Claude Code tells Claude not to render an HTML widget and to collect exchange credentials in plain conversation, either one field at a time or all in a single prompt. Its template reads:

```
To connect <Exchange Name>, I need the following:

**Account Name** (required) — a friendly name for this account in Tres
**API Key** (required)
**API Secret** (required, will be stored securely)
**Tags** (optional) — comma-separated tags

Please provide these values. Keep API secrets private — do not share them in public channels.
```

Account name, API key and API secret are required, while the comma-separated tags are optional.